How often the hub looks for updates, where it sends word of them, and whether it asks before applying them are all choices left to a Legal Builder Hub user. Checks may run daily, weekly or on demand, notices may go to Slack or appear in-session, and updates may be automatic or wait on a prompt. In the plugin's profile, defined in Anthropic's claude-for-legal repository, these three settings are grouped under update preferences.